**Asking about Bitmovin docs and encoding from Claude**

For Bitmovin documentation, three tools are available in Claude, and their names indicate asking the docs (`general_docs_ask_bitmovin_docs`), fetching a docs page (`general_docs_fetch_docs_page`) and searching SDK examples (`general_docs_search_bitmovin_sdk_examples`). Encoding has a single listed tool of its own, `encoding_ask_bitmovin_encoding`. The four tools come with the Bitmovin connector, found in the Claude marketplace.